A `wait` call is an ordinary `tool_use` block. With async tools on the Messages API (Claude Opus 4.8 and newer models), Claude makes it when it has nothing else to do or say until a slow tool's result arrives. In this assistant message the input is empty and a text block comes first:

```json
{ "role": "assistant", "content": [
  { "type": "text", "text": "The tests are running." },
  { "type": "tool_use", "id": "toolu_02", "name": "wait", "input": {} }
] }
```

The application answers the call itself, so the waiting happens on the application's side.